Claude's access to Sentry in Claude Tag should not hang on any one person. A user auth token would tie the access to a person, so it is the less suitable choice when setting up the Sentry connector, which pulls errors and stack traces into threads. To avoid that tie, prefer an internal-integration token and scope it to the projects Claude should read.